**Troubleshooting: a Claude Files API cleanup job leaves files behind**

*Setting.* A Python job uses `client.files` (SDK 0.124.0 or later, no beta header) to remove stored files named `draft.pdf`. The Files API is not available on Amazon Bedrock or Google Vertex AI, so this entry doesn't apply there.

*Symptom.* The job finishes, yet some `draft.pdf` files remain in storage.

*Likely cause.* The job reads `client.files.list().data`. That attribute contains the first page of results only, so matching files on later pages are never seen.

*Fix.* Drop `.data` and iterate the list result directly, which makes the SDK auto-paginate through all pages. Every listed object carries `id`, `filename` and `size_bytes`: match on `filename`, log `size_bytes`, and hand `id` to `client.files.delete`, which removes one file by its ID.

```python
import anthropic

client = anthropic.Anthropic()

stale = [f for f in client.files.list() if f.filename == "draft.pdf"]
for f in stale:
    print(f"Deleting {f.id} ({f.size_bytes} bytes)")
    client.files.delete(f.id)
```

*Related symptom.* A log mentions a file ID, and nobody knows whether that file should be removed too.

*Fix.* There is no need to scan the whole listing for it. `client.files.retrieve_metadata` takes one ID and returns that file's metadata, including `filename` and `mime_type`.

```python
file_info = client.files.retrieve_metadata("file_011CNha8iCJcU1wXNR6q4V8w")
print(file_info.filename, file_info.mime_type)
```

Listing and deleting are free operations. Total storage is 1 TB per organization, and files without an expiry stay until someone deletes them.